Two colleagues at a translation agency disagree over an architecture diagram. Their agent executes commands to convert and clean subtitle files, and one of them assumes that any container already keeps those commands away from the host's operating system core.

For self-hosted Claude Managed Agents on Kubernetes, that separation comes from a specific component. A sandboxed runtime, either gVisor or Kata, separates agents' commands from the node's kernel, and Anthropic recommends using one of the two.

An ordinary container doesn't provide it. When sandboxes run under `runc`, the standard container runtime, agents' commands share the kernel of the node they are on. A flaw in that kernel can then hand an agent control of the node and every pod on it. The diagram should show gVisor or Kata between commands and kernel, or show a shared kernel if the nodes can run neither and use `runc`.